A returns-handling assistant for online stores provisions new merchants in one pipeline run. The last two stages flag the merchant as qualified and then point its chats at the protected workspace, with no pause between them.

That cutover needs a gate. With Enterprise Frontier Safeguards (EFS) on Claude Platform, Anthropic can refuse a customer's requests in a workspace with EFS on until it has approved the customer's user profile. The pipeline should retrieve the profile with `GET /v1/user_profiles/{id}` and read `programs.efs.status`. While the value is `pending`, nothing is decided: the merchant's requests stay out of the workspace with EFS on, and the pipeline checks again later.

Anthropic usually decides within seconds, but approval isn't guaranteed. The pipeline moves forward on `active`, once the `storage` and `human_review_exemption` features are `active` as well.